An organization admin has a part in any move from a legacy workspace key to a service account key on Claude Platform. The developer asks the admin to create the key, which acts as a service account instead of as a person. When no suitable service account exists yet, the admin has two more tasks: creating it on the Service accounts page of the Claude Console (`platform.claude.com/keys/service-accounts`) and adding it to the workspace.